A Claude Code plugin's eval cases live in `evals/` by default. An author who stores them somewhere else records the location in the manifest (`plugin.json`) under `experimental.evals`, one of the experimental keys whose shape in the manifest may change. To choose a different directory from the command line, pass `--eval-dir` to `claude plugin eval`; that option takes precedence over the manifest value.